Commuters using a city transit kiosk stand in front of a blank panel while Claude looks up departures and composes a reply. The Ruby developer wants words to appear as they are generated. He believes this means replacing the SDK's automatic tool handling with his own loop, and he has set aside a week for the rewrite.

The rewrite is unnecessary. The kiosk uses the Claude SDK tool runner (beta), which calls the API, executes tool functions, feeds the results back and repeats until Claude stops calling tools. The runner supports streaming, so a need for streamed responses is no reason to move to a manual agentic loop.

The reasons that do justify a manual loop on the Messages API are human-in-the-loop approval, custom logging, conditional execution and async tools. A departures lookup with streamed text involves none of them.